**Two services, two tool versions, the same Skills**

Consider a company with two services calling the Claude Messages API, each configured with a different current version of the code execution tool. Both can use Agent Skills such as the PowerPoint or PDF Skill, since the Skills requirement is met by any current code execution tool version. One service might send `code_execution_20260521`, the version in Anthropic's introductory Skills examples, while the other sends `code_execution_20250825`. If either team changes versions, the string to use is the tool `type` that the code execution tool page lists.